**`check-gateway` defaults to `Authorization`**

`cma-server check-gateway`, in self-hosted Claude Managed Agents, sends valid and invalid agent tokens (short-lived JWTs that name an agent) to an MCP gateway. A run exercises only one header. With no extra flag that header is `Authorization`. Adding `-agent-token-header` makes it `Agent-Identity-Token` instead:

```bash
./cma-server check-gateway -config check-gateway.yaml -agent agent_011CYm1BLqPXpQRk5khsSXrs \
  -url https://mcp-gateway.example.com/tickets -agent-token-header
```

Here `check-gateway.yaml` is a settings file made for the command, and `-agent` is the ID of an agent that the gateway allows.